Success, for a scheduled run of a Claude Managed Agents deployment, is defined in webhook terms (beta) as having created a session. That result arrives as `deployment_run.succeeded`, and a run that created no session is reported as `deployment_run.failed`. Either one can be linked to the earlier `deployment_run.started` through the shared run ID in `data.id`. None of the three is sent for a run started manually.